Does a setting on the first backup model leak into the second backup's run? It doesn't. The second one begins again from what you originally sent to the Claude API, adding only its own entry. It sees the same `tool_choice`, `tools`, `system` and `messages`, along with the other fields, and runs on the request's `service_tier`. Output limits are separate too, so the total streamed may exceed any single `max_tokens`. This independence between attempts is a rule of server-side fallback, the beta behind the `fallbacks` field.